**Q: A form submit changed the page title and nothing else. Worth telling Claude, or is tab state only for `new_tab` and friends?**

Report it. In the browser use tool (`browser_toolset_20260801`), results for members other than `new_tab`, `switch_tab`, `close_tab` and `list_tabs` may optionally carry a `browser_state` block, the structured report of your browser's tabs. Send one when tabs opened or closed, the active tab changed, a title or URL changed, or you have `state_changes` (tab openings or download events) to report.

Include the whole `tabs` inventory each time, never just the tab that changed. On a result that also has text, Claude then sees the new state without calling `list_tabs`. Sending the block more often than needed costs nothing, because the API doesn't render identical tab state again.